Lena, a support team lead, asked Claude in Slack to fetch data from an internal service and got an error back. Her company has several connections, and she wants to tell the admin which one failed.

Claude's reply may already say. In Claude Tag's federated agent access, a request that can't be sent with a federated credential (a gateway, AWS role, Google Cloud identity, or authorization server connection) fails with an HTTP status and a one-line reason, and Claude usually quotes it in the thread.

For HTTP 403 and 502, the reason can carry the connection's name in parentheses, such as `("gateway.example.com")`. The name is left out in some cases, such as a channel where Claude has channel-only access. Neither of the two 503 reasons names a connection. Lena can copy the status and reason to her admin as quoted.